Take two self-hosted Claude Managed Agents deployments with single sign-on, one for trusted code and one for untrusted code. A token for one of them should be refused by the other. You get that result when no entry under `audiences` is listed by both deployments. To control who works at each trust level, grant a role only to the callers permitted at that level, and do not configure a `default_role` in either deployment.